Plain-text URLs, numbers that do not match the model and skipped verification are three pitfalls that affect the reliability of an initiation report. Claude is told to handle them by making every citation a clickable hyperlink, testing several of the links, and checking every figure so that it agrees exactly with the Excel financial model. The quality check that covers this work is mandatory under the Task 5 (Report Assembly) reference of the initiating-coverage skill, in the equity-research plugin of Anthropic's anthropics/financial-services repository.